**Weekly collection of batch results: any risk?**

*Our routine is to let Claude batches pile up and harvest the results on Fridays. We recently added Resumable Messages to those requests. Does the routine still hold?*

It needs to change for those requests. With Resumable Messages in the Message Batches API, a result of type `succeeded` can be a paused turn and not a finished one. Continuing that turn depends on its resumption token, and the token can expire soon after the batch ends. Waiting until Friday risks losing the chance to resume.

Poll the batch until its `processing_status` becomes `ended`, then read the results promptly. Check each `succeeded` result for a pause, and resume any paused turn right away.